`test-generator`, a sample agent in the AI-Assisted Agent Generation Template of the plugin-dev plugin for Claude Code, is given both responsibilities and an output format. Its system prompt tells it to generate test cases covering happy paths and edge cases, follow project testing conventions and ensure high code coverage. The deliverable is whole test files, specified as follows:

```markdown
**Output Format:**
Generate complete test files with:
- Test suite structure
- Setup/teardown if needed
- Descriptive test names
- Comprehensive assertions
```